The HIPAA configuration, when applied to an organization, leaves Claude Code Remote Control off by default. Remote Control connects claude.ai/code or the Claude mobile app to a session on your machine. The resulting error, "Remote Control is disabled by your organization's policy", doesn't say to contact your organization admin in this case. To confirm the cause, run `/status` and look for `HIPAA` on the `Organization configuration` line. An Owner can turn Remote Control on once the unified HIPAA configuration is applied, and you then restart Claude Code.